Over four rounds of revisions, Jonas kept adding to his legal-citation Agent Skill's `description`: a clause for missed prompts here, a sentence about out-of-scope tasks there. What began as two lines had become a dense block, and he had never measured it.

Descriptions tend to grow during optimization. The Agent Skills specification enforces a hard limit of 1024 characters on the `description` field in the `SKILL.md` frontmatter.

The length check therefore belongs inside the revision step. Each time Jonas rewrites the description, he counts its characters and confirms it stays under 1024 before evaluating it again. If a draft runs over, he trims it; a few sentences to a short paragraph is usually the right size.